A bakery owner named Tomás has a dozen phone clips of bread coming out of the oven, a few photos of the shop and a link to his own web page. He knows roughly what he wants the finished video to feel like but not how to build it. The Cardboard app in Claude is designed for this starting point. He describes the video he wants, and Cardboard turns his material into an edit. It accepts clips, photos, recordings or a link as inputs. The result is an edit he can watch, change and export right in the chat, so he can view the first version, ask for adjustments and take out the final file from the same conversation.